# Design note: what Claude Desktop keeps, restores and deletes

Four changes from December 2026 determine whether a person's messages and files survive a routine action in Claude Desktop.

**Recoverable: a cleared Code session.** The `/clear` command became reversible in v19.9903.0 (2026-12-10). Undo clear and Redo clear were added to Code sessions to bring back earlier messages, and they work after a restart as well.

**Preserved: Cowork's files during a resize.** In third-party (3P) deployments, the same release introduced `coworkVmDiskSizeGB`, which accepts 10 to 100 GB and falls back to 10 if unset. It sizes each user's disk for Cowork's working files. An existing disk retains its files and grows at the next start when the computer has 5 GB free.

**Deleted: untracked files in a merged worktree.** Archiving in Code grew more thorough for 3P deployments in v19.9903.0. After a session's pull request merges, an archive performed by Auto-archive or by Claude deletes the worktree's untracked files in more cases than before. Files worth keeping should be committed or moved out of the worktree.

**At risk: new files on a full Mac.** Version 19.28495.1 (2026-12-15) changed the Claude tab's workspace on macOS and Linux in 3P deployments, so that from its next update it could take up less disk space. On Macs, some space should stay free. If the disk fills, files just written inside the workspace can be damaged, and commands keep failing until the app restarts.